**grant-rfp-writer: submit early**

The grant-rfp-writer skill, included in Anthropic's Small Business plugin, ends its drafting guidance with the advice "Submit early." It applies to grant and RFP responses sent through a submission portal. The skill's reason is that portal traffic on deadline day is "a real and recurring cause of missed submissions," and it adds that there is no appeal when a submission is missed.